**Who is affected when an organization shares Claude Code sessions**

When an organization agrees to share its Claude Code sessions with Anthropic, the decision reaches everyone in it, not only the person who made the choice. All members fall under the setting, and all of them are told about the enrollment. An organization should expect both effects when it joins the Development Partner Program, the voluntary program that lets Anthropic use Claude Code sessions to improve its services.